# Advice column: three letters about Managed Agents requests

All three answers concern Claude Managed Agents over raw HTTP, with the header `anthropic-beta: managed-agents-2026-04-01`.

**"A colleague and I wrote the `agent` field of `POST /v1/sessions` differently. Who is wrong?"**

Possibly neither of you. The field accepts the ID alone, as in `"agent": "agent_abc123"`. It also accepts an object, `{"type": "agent", "id": "agent_abc123", "version": 1}`, in which `type` is the literal `"agent"` and `version` is a number. The object is the spelling with a place for the version.

**"My cloud environment uses limited networking. Where do I name the one API my job calls?"**

Put the hostname in `allowed_hosts`, an array inside `networking`, which is itself inside `config`. A full body for `POST /v1/environments` looks like this:

```json
{"name": "restricted-env", "config": {"type": "cloud", "networking": {"type": "limited", "allow_package_managers": true, "allow_mcp_servers": true, "allowed_hosts": ["api.example.com"]}}}
```

Replace `api.example.com` with your host and leave `type` as `limited`.

**"My agent's toolset has `"permission_policy": {"type": "auto"}`, yet a tool call stopped and asked for approval. I leave these runs going over the weekend. May I approve everything in advance?"**

The pause is expected, because a call can wait for your approval under the `auto` permission policy. Your weekend runs have no one watching them, and for such runs the answer to a paused call is `deny`. As for approving everything, no: replying `allow` to each paused call regardless of what it does is never the way to handle them.